Two projects are on the roadmap at a home-care agency: a safeguarded Claude assistant for drafting job postings, and a caregiver-note organizer that will handle protected health information (PHI). The agency will need a Business Associate Agreement (BAA) with Anthropic for the second one, and it has no Legacy Zero Data Retention (ZDR).

For a company that has or needs a BAA and has no Legacy ZDR, Claude Platform calls for two organizations. Enterprise Frontier Safeguards (EFS), in beta, runs in an organization with no PHI in any workspace, so the job-posting assistant belongs there. The caregiver-note organizer runs in a separate organization with HIPAA readiness turned on, which itself needs a BAA.

Placing both projects in different workspaces of one organization wouldn't work. EFS isn't covered under a BAA, and an organization with HIPAA readiness turned on can't get EFS.